Sending a case timeline to a regulator, to opposing counsel, or to business stakeholders outside the engagement can waive protection over the timeline and also over the documents behind it. The risk arises because a timeline built from attorney-client-privileged, work-product-protected or common-interest / joint-defense material takes on that material's protection status. The recommended handling is to keep it with privileged matter material, follow house privilege conventions when marking it, and decide on distribution deliberately. This warning is the privilege-inheritance notice in the working chronology template of `/chronology`, a skill in the litigation-legal plugin of Anthropic's claude-for-legal repository.